**Multi-shot prompting for edge cases**

Multi-shot prompting, the practice of including several sample input/output pairs in a prompt for Claude, is especially useful for edge cases. An edge case, also called a corner case, is an input that Claude might struggle with or misclassify without guidance. The examples in a prompt should therefore focus on those inputs. In tweet sentiment analysis, sarcasm is such a case: a sample tweet like "Oh yeah, I really needed a flight delay tonight! Excellent!" paired with "Negative" gives Claude a clear pattern to recognize.